**Where the search vendor key goes in Claude Desktop on 3P**

A Brave, Tavily, or Exa key is a secret, so it does not belong in the `headers` object of the built-in `websearch` entry in Claude Desktop on third-party (3P). That object is only for non-secret values. The key is supplied by an executable that writes a flat JSON object to stdout. Exa takes `{"x-api-key": "<key>"}`, Brave takes `{"X-Subscription-Token": "<key>"}`, and Tavily takes `{"Authorization": "Bearer <key>"}`. The field that points to this executable is `headersHelper`.